Session event stream is the name of the Claude Managed Agents (beta) channel for sending events, streaming responses, and interrupting or redirecting a session while it runs. In a session working on an outcome, meaning a target result graded against a rubric, a `user.message` event directs the agent's work as it progresses. A `user.interrupt` event pauses work on the current outcome and marks the `result` of the `span.outcome_evaluation_end` event as `interrupted`.